Before touching a tangled billing module, Ingrid likes to have the approach worked out by one model and the edits carried out by another. Switching models by hand at each step is tedious, and she wonders whether her coding tool can make the switch for her.

Claude Code version 1.0.77 added Opus Plan Mode for this pattern. It is a setting found in the `/model` command. Once it is selected, Claude Code runs Opus only in plan mode and uses Sonnet otherwise, so the planning stage goes to Opus and the remaining work goes to Sonnet. To turn it on, Ingrid opens:

```
/model
```

and chooses the Opus Plan Mode setting. The Opus in Claude Code had been updated a few releases earlier: version 1.0.69 upgraded Opus to version 4.1.